Out of REST habit, the developer of a code-review bot wired the "save changes" action for stored secrets to `PUT`, then considered `PATCH`. The bot runs on Claude Managed Agents, and its repository host has issued a replacement token.

Neither verb is the one that the Managed Agents API (beta) uses here. Changes to a vault (the container of secrets attached to sessions) or to a credential (one secret inside it) are sent as `POST` to the resource's own path:

```
POST /v1/vaults/{vault_id}                               UpdateVault
POST /v1/vaults/{vault_id}/credentials/{credential_id}   UpdateCredential
```

The ID at the end of the path is what separates an update from a create: `POST /v1/vaults/{vault_id}/credentials` without a credential ID is CreateCredential. In the Python and TypeScript SDKs, the update calls are `client.beta.vaults.update` and `client.beta.vaults.credentials.update`.